Directly after a server tool call or result is the only point at which certain Claude API requests can pause. The restriction covers requests sent to a model unable to continue an incomplete block, those that include a strict tool, those that set an output format, and some that use `stop_sequences`. It is a limit of Resumable Messages, the beta feature for resuming a stopped turn, enabled with `resumption-2026-10-08`.